A developer who builds chat tools for a retail company sends a patch to the Anthropic SDK for Ruby. Her idea is to tidy up requests before they leave: reject values she believes the server would refuse, fill in a missing field, and strip out parts that look unnecessary. She asks whether reviewers will welcome it.

They are told to flag it. `REVIEW.md` in anthropics/anthropic-sdk-ruby lists two relevant items to report as Important. One is a client-side copy of validation that the API does. The other is "code that validates, reorders, defaults or drops part of a request the caller built". Her early rejection falls under both items, while the filled-in field and the stripped parts fall under the second. To pass review, the patch leaves the caller's request as built and leaves the API's validation to the API.